A platform architect runs a fleet of services that talk over gRPC, and she wonders what stood in the way of describing Model Context Protocol (MCP) messages for a transport other than JSON-RPC.

SEP-1319, an MCP proposal created on 2025-08-08, addressed exactly that obstacle and called it the most critical of its motivations. Request payloads were defined inside JSON-RPC method definitions, and this tight coupling was the primary blocker to defining bindings for other transport protocols. The proposal cited gRPC as a popular community request at the time. A binding for such a transport needs request and response messages defined independently of any transport, which the inline structure made practically impossible. SEP-1319 supplied the groundwork by moving payloads into named schemas such as `CallToolRequestParams`, while leaving the JSON wire format as it was. For requirements today, she should consult the current MCP specification and its changelog.